**Q: How much faster did marketing legal review get at Anthropic with Claude in Slack?**

Anthropic reported in an August 28, 2026 post that turnaround dropped from a day (or longer) to 30 minutes per asset. The change came after Molly Villagra, a product counsel on Anthropic's legal team, created a dedicated Slack channel where Claude Tag examines every marketing asset first. Claude Tag is the product that brings Claude into chat tools like Slack, where it can be tagged in a thread like a colleague. The figure carries a caveat from Anthropic: turnaround times in the post reflect individual employees' experiences with specific tasks, and results vary with the task, the tools connected and how Claude Tag is set up.